**The Couchbase Plugin for Claude: An Overview**

The Claude plugin marketplace lists a plugin named Couchbase, which its listing describes as the official Couchbase plugin. It combines two kinds of component. One is an MCP server, which links the plugin's work to the user's real Couchbase cluster. The other is a set of skills, each of which covers one task and states when it should be used.

According to the listing, the plugin lets a user connect to a live Couchbase cluster and explore its data. It also supports writing and running SQL++ queries, optimizing queries and GSI indexes, and designing data models. The listing says that this work is grounded in the user's real cluster via the Couchbase MCP server.

The plugin has five parts. The first is the Couchbase MCP server, which runs on the user's computer. The other four are the skills `couchbase-data-modeling`, `couchbase-mcp-setup`, `couchbase-natural-language-querying` and `couchbase-query-optimizer`.

Data modeling shows how the server and a skill work together. The `couchbase-data-modeling` skill designs document models, chooses document boundaries and picks access patterns for Couchbase. Its design work is grounded in real cluster data, which comes via the MCP server. The skill's description says to use it whenever the user asks about a document model.